**Getting thumbnails into the hill-climbing report**

For the report on a Claude-powered app's eval run to display a thumbnail, and for the analyzer subagent to reach the actual file, the trace has to point at the sidecar file where the payload was saved. The pointer belongs exactly where the payload occurred in the turn. Non-image binaries are referenced by a markdown link, while images are written as `![](<path from flow root>)`.